Reusing a Google Cloud KMS key for Claude's customer-managed encryption keys (CMEK) feature takes two steps in order: label the key, then give Anthropic's service account access to it. A full resource name has the form `projects/<your-project-id>/locations/<region>/keyRings/<your-keyring-name>/cryptoKeys/<your-key-name>`, so it supplies every value the labeling step needs except your Anthropic organization ID, which must be lowercase. Labels already on the key survive the change. The command is `gcloud kms keys update`:

```bash
gcloud kms keys update <your-key-name> \
  --project=<your-project-id> \
  --location=<region> \
  --keyring=<your-keyring-name> \
  --update-labels=anthropic-org-<ORGANIZATION_UUID>=true
```